**Q: So I've got a long shell command going and an agent working at the same time in Claude Code. If I hit Ctrl+B, what goes to the background, the command or the agent?**

Both go. Claude Code 2.1.0 unified Ctrl+B backgrounding for bash commands and agents, and since that release pressing Ctrl+B backgrounds all running foreground tasks simultaneously. In your case a single keypress moves the shell command and the agent together. The shortcut can be switched off: the `CLAUDE_CODE_DISABLE_BACKGROUND_TASKS` environment variable, added in 2.1.4, disables all background task functionality, Ctrl+B included.